One AI role may feel comfortable to claim, while another may be hard to say out loud to a client or peer. Learners are asked to identify both and to examine what lies behind the hesitation. They also consider whether their map of AI touchpoints held any surprises and whether they had deliberately not been looking. These prompts make up the reflection in Claude Academy's lesson "AI roles as Delegation outcomes", part of "AI Fluency for Creative Work".